**Why do citations from my PDF look different from the ones for my plain text file?**

The citation type follows the kind of document being cited. In a response from the beta Claude Messages API, a `text` block has a `citations` field, an array of citations supporting that text, or null. The mapping is:

- A PDF produces `page_location`.
- Plain text produces `char_location`.
- A content document produces `content_block_location`.

Two further citation objects exist: `BetaCitationsWebSearchResultLocation` for web search results and `BetaCitationSearchResultLocation` for search results. That makes five possible kinds, so code that reads citations from mixed inputs should handle each kind it can receive, as well as a null `citations` value.